Architects at a small studio re-export their site drawing many times a day, always to one shared link. Their review bot, running on Claude Opus 5.6, attaches that link at the start of a long conversation.

Trouble arrives with the next export. Claude Opus 5.6 has preserved thinking, and for a file given by URL the Claude API compares the fetched bytes. New bytes behind the old address are a change to an earlier message. Such a change can invalidate the thinking after it, fail the prefix check and produce a 400 error.

Whenever hosted content might change, the Claude API offers two better forms: a `file_id`, or the file as base64 data. The bot should use one of them from the very first request of the conversation. URLs remain fine for files whose content stays the same, including renewed signed URLs.